**Architecture Review Comments: A Repo-Refactoring Service on Claude Managed Agents**

The proposal describes a service that refactors a code repository on request. Four of its statements need revision before approval.

**Proposal, step 1: "Open a session, then attach an agent definition."** The order is reversed. Agent creation is a prerequisite, and every flow starts with `POST /v1/agents`. The session is created afterwards at `/v1/sessions`, where it refers to the agent by ID along with an environment and initial instructions.

**Proposal, step 2: "Call the containers endpoint to create a workspace."** No such endpoint exists. What you manage is the Environment, at `/v1/environments`, a template that defines the configuration for container provisioning. The Container is the workspace provisioned from that template.

**Proposal, step 3: "The container hosts the agent loop."** Please redraw this boundary. Anthropic's orchestration layer runs the loop, which consists of Claude and its tool calls. The container is an isolated compute instance for executing tools, so the bash commands, file edits and code runs of the refactor happen there, each one triggered by a tool call from the loop.

**Proposal, step 4: "The repo and MCP credentials are part of the environment."** Both belong with the session. A repo is a resource, as are files and memory stores, and resources are attached to the session at startup. MCP credentials are referenced from the session by vault IDs.

**Requested rewrite.** Create the agent first. Have an environment available that describes the container. Then create a session that names both, attaches the repo as a resource, and lists the vault IDs it needs.